Sixteen-bit PCM is the format of raw audio captured with the Zoom Video SDK for Linux, according to the Zoom plugin's guide in anthropics/knowledge-work-plugins. The bytes come from `GetBuffer()` and their length from `GetBufferLen()`. To interpret them, code can ask for the sample rate with `GetSampleRate()` and the channel count with `GetChannelNum()`, while `GetTimeStamp()` supplies the timestamp. Each of these is a method of `AudioRawData`, held below in a pointer named `data_`:

```cpp
char* buffer = data_->GetBuffer();       // PCM 16-bit
unsigned int len = data_->GetBufferLen();
```